**Scope of the Compliance API and Access Transparency under Enterprise Frontier Safeguards**

Two recording features come with Enterprise Frontier Safeguards (EFS, in beta), and they operate at different levels: one per organization, the other per workspace.

The Compliance API works at the organization level. Accepting the EFS terms switches it on, and it begins recording activity. It reaches the accepting organization and every other eligible organization linked to the company's Verification Portal profile (portal.anthropic.com). An organization linked to that profile after acceptance can get it as well. A parent relationship behaves differently: if a Claude Console organization has a parent organization, neither the parent nor the other organizations under that parent receive the Compliance API from it. A Claude Console organization that has EFS has no way to turn the Compliance API off on its own.

Access Transparency works at the workspace level. It records access by Anthropic personnel to the data that it covers, and once on, it stays on. Its triggers depend on where Claude is used:

| Action on a workspace | Claude Platform, or Claude Models on Google Cloud (Anthropic managed) | Claude Platform on AWS |
| --- | --- | --- |
| Turn on EFS | Trigger | Trigger |
| Attach a customer-managed key | Trigger | Trigger |
| Turn off Anthropic Human Review | Trigger | Not among the triggers |

Each trigger affects one workspace at a time. A company that offers EFS to its customers follows different Access Transparency rules, but only in the organization that carries those customers' traffic. The Anthropic account team can tell a company which of its organizations and workspaces have Access Transparency.